**Troubleshooting: Claude Code with in-app Workforce Identity sign-in to Google Cloud**

These entries cover organizations whose Enterprise Admin Console has Claude Code sign developers in to Google Cloud through their identity provider.

**`You are not signed in to Google Cloud`**
The developer has to sign in a second time, with `/login` in Claude Code, or with `claude auth login --organization-gateway` in a terminal for VS Code users. Do the same for messages that start with `Your sign-in to Google Cloud has ended` or `The request to renew your sign-in to Google Cloud was refused`.

**`one of these is missing, too long, or can't be used`, followed by `audience, userProject, authFlow, oidc`**
The names after the colon point to fields on the **Connection** page, and every prompt is refused until an admin corrects them.

- **Workforce Identity audience** takes this form: `//iam.googleapis.com/locations/global/workforcePools/POOL/providers/PROVIDER`
- **Workforce Identity IdP (OIDC)** needs **Client ID**, plus either **Issuer URL** or both **Authorization URL** and **Token URL**. Each address starts with `https://`.
- **Workforce Identity billing project**, if filled in, must be a Google Cloud project ID or project number.
- A client ID can be up to 512 characters, and scopes up to 512 characters each. Before Claude Code 2.1.345 the limits are 128 characters for a client ID and 512 characters for all scopes in total.

**`Google Cloud refused this sign-in. Ask your admin to check the Workforce Identity settings.`**
Sign-in at the identity provider succeeded, but Google Cloud wouldn't exchange that provider's ID token for a Google Cloud token. Compare **Workforce Identity audience** and **Workforce Identity billing project** on the **Connection** page with your workforce pool and its provider in Google Cloud. Then confirm that the provider's client ID equals **Client ID** in **Workforce Identity IdP (OIDC)**.